**SEP-2148: getting-started steps for new Contributors**

SEP-2148, the MCP Contributor Ladder created on 2026-01-15 and now Final, suggests four ways for a newcomer to begin working on the Model Context Protocol (MCP):

- Review the Contributing Guide at modelcontextprotocol.io/community/contributing.
- Join the community channels, which are Discord and GitHub Discussions.
- Look for issues tagged `good-first-issue` or `help-wanted`.
- Attend working group meetings.

These steps are recommendations. The Contributor role, which covers anyone who has contributed to MCP in any form, carries no formal requirements.